When a user types "What is quantum computing?" into a chat interface and clicks send, the question travels to the developer's own server, continues to the Anthropic API, gets processed by Claude, returns to the server, and finally reaches the screen of the client app. Those steps make up the five-phase request flow behind every interaction with Claude through the Anthropic API: request to server, request to Anthropic API, model processing, response to server, and response to client.